A platform engineer named Tomasz is adding language server settings to an internal Claude Code plugin. He has two files open and can't decide where the settings go. One is the plugin's entry in `marketplace.json`, the file that defines the team's plugin marketplace. The other is the plugin's own `.claude-plugin/plugin.json`.

Since this plugin ships a `plugin.json`, that file is the manifest, so Tomasz declares `lspServers` there rather than in the marketplace entry. The same rule covers `mcpServers`, `userConfig`, and `channels`. The entry's `strict` setting deals with a different group, the six component fields `commands`, `agents`, `skills`, `hooks`, `outputStyles`, and `themes`. An entry acts as the manifest, with fields such as `lspServers` applying from it, only when the fetched plugin has no `plugin.json`.